Before launching a campsite-booking helper on AWS, a developer sketched a home-made gateway to decide which internal services may call Claude and which may only look things up. Claude Platform on AWS uses AWS IAM for access control, so policies can make that decision. Every API route maps to an IAM action under the service prefix `aws-external-anthropic`, and the resource type is `workspace`. For example, `POST /v1/messages` maps to `CreateInference`.

Action names follow the AWS `VerbNoun` convention, with verbs chosen so that two wildcards form a clean read-only boundary:

```text
aws-external-anthropic:Get*
aws-external-anthropic:List*
```

Read-only here includes downloads, such as file content through `GetFile`. Managed policies, among them `AnthropicReadOnlyAccess` and `AnthropicInferenceAccess`, are available for common access patterns.